A customer support software vendor upgrades its infrastructure only a few times a year, so its self-hosted Claude Managed Agents deployment on Kubernetes is several releases behind. A developer needs to suspend the ticket-triage agent for a week and wants the sessions' working files intact afterward.

One extra check applies to him. On a Kubernetes deployment that doesn't run the latest release, find out whether the `dispatcher.retentionDays` setting can delete files during a pause. He shouldn't assume that the `/workspace` volumes stay in place just because the agent is paused.

Files that he can't afford to lose can be copied out. The volume's name on Kubernetes is `workspace-<sandbox-name>`, and he can mount it read-only or copy from the running pod. A tool that doesn't follow symbolic links, such as `tar`, suits the copy, and `tar -tf` shows whether the expected files were captured.